Letting Slack users question Claude about a codebase, while not letting Claude alter it, became an option for admins on Team and Enterprise plans in December 2026. The codebase in this case is a GitHub repository, and the feature is read-only GitHub access for Claude Tag. Anthropic's changelog entry announcing the support is dated December 7, 2026.